**Q: I assumed monday.com's leadership dictated every product choice in its AI transformation. Is that how it went?**

Not quite. The mandate to transform the product did come from the top, according to an August 2026 claude.com article, but each team and each employee had to translate it into concrete product choices and build their own agents. Orly Stern Izhaki, VP of Product, AI Works Platform at monday.com, put the starting insight this way: "Adopting AI features is not the same as becoming an AI company." Izhaki's team then set out to reimagine monday from a work management tool into a place where people and agents get work done together.